Halfway through refactoring a pricing script, a data analyst named Tomás sees this message in Claude Code and wonders whether something has broken:

```text
We're changing auto mode to no longer charge for classifier requests in Claude Code. However, this session isn't eligible.
```

The message concerns auto mode, the permission mode in which a classifier checks actions such as shell commands before they run. It means that the server's checks aren't reaching his session, so Claude Code is making its own classifier requests instead.

Auto mode keeps working. The consequence for Tomás is billing: on his account, those classifier requests count toward token usage as before. There is one exception. If the API has stopped accepting Claude Code's own classifier requests, he approves most of the actions auto mode would check, or they are denied.